Kenji, a solo developer, built a small service that lets Claude look up recipes from his cooking app. Everything else he runs is serverless, and he would like to host this piece the same way as more people start using it.

His service is an MCP server, meaning it speaks the Model Context Protocol (MCP), and the spec release MCP 2026-07-28 addresses his case through its stateless core. That release, live since July 28, 2026, moves MCP from a bidirectional stateful protocol to a request/response model. As a result, MCP servers can deploy on serverless and edge infrastructure.

Anthropic says this simplifies both building MCP servers for Claude and scaling their usage as adoption grows. When it announced the release, Anthropic said support was being rolled out across Claude products and suggested starting with the spec and SDKs.